**Design note: porting a Claude Messages API call from Java to Rust**

Our Java service sends a single user message to Claude, and we are writing the same call with the Anthropic Rust SDK. Both SDKs assemble a `MessageCreateParams` with a builder and hand it to `client.messages().create(params)`, so the structure carries over. The names differ in several places.

Existing Java code:

```java
var client = AnthropicOkHttpClient.fromEnv();
var params = MessageCreateParams.builder()
    .model(Model.CLAUDE_OPUS_5_6)
    .maxTokens(1000)
    .addUserMessage("Name three renewable energy sources.")
    .build();
Message message = client.messages().create(params);
```

Rust counterpart:

```rust
let client = Client::from_env()?;
let params = MessageCreateParams::builder()
    .model(Model::ClaudeOpus5_6)
    .max_tokens(1000)
    .messages([MessageParam::user("Name three renewable energy sources.")])
    .build();
let message = client.messages().create(params).await?;
```

**Client and imports.** Java imports `com.anthropic.client.okhttp.AnthropicOkHttpClient` and takes `Message`, `MessageCreateParams` and `Model` from `com.anthropic.models.messages`. Rust covers its needs with `use anthropic::{Client, types::messages::{MessageCreateParams, MessageParam, Model}};`. The factory method changes from `fromEnv()` to `from_env()`, followed by `?`.

**Builder names.** The model constant `Model.CLAUDE_OPUS_5_6` becomes `Model::ClaudeOpus5_6`, and `maxTokens` becomes `max_tokens`.

**The user turn.** Java passes a string to `addUserMessage`. Rust first makes a message with `MessageParam::user` and supplies it in an array to `messages`.

**Execution.** The Java call returns a `Message` directly. The Rust call ends in `.await?`, so our port runs it within an async entry point declared as `#[tokio::main] async fn main() -> anthropic::Result<()>`, which finishes with `Ok(())`.